**How many provider blocks if Terraform handles both Claude Console and Claude Tag?**

Two. Claude Tag, whose API is in beta, is limited to Claude Enterprise organizations, and a Claude Enterprise organization is separate from a Claude Console organization. The Anthropic Terraform provider (`anthropics/anthropic`) covers this case with its multiple identities feature: you write one provider block for the Console organization and another for the Enterprise organization.

The Enterprise block, which is the one that Claude Tag resources rely on, carries that organization's ID in `organization_id` and needs an Enterprise Admin API key of the same organization. If the key comes from any other organization, the organization pin stops the provider.